**Review checklist for HTTP and WebSocket MCP servers in a Claude Code plugin**

This checklist draws on the Model Context Protocol (MCP) server types reference in the plugin-dev toolkit (anthropics/claude-plugins-official).

*Secure connections.* HTTP servers should use HTTPS for all connections. WebSocket servers should use WSS (secure WebSocket) and never WS.

*HTTP credentials.* Tokens belong in environment variables and are referenced from a `headers` object. The three documented patterns are `"Authorization": "Bearer ${API_TOKEN}"`, `"X-API-Key": "${API_KEY}"`, and this custom pair:

```json
{
  "headers": {
    "X-Auth-Token": "${AUTH_TOKEN}",
    "X-User-ID": "${USER_ID}"
  }
}
```

A 401 response sends the reviewer back to these headers, and a 403 means permissions need verifying.

*HTTP resilience.* Look for retry logic for transient failures, rate-limit handling and appropriate timeouts. The response to a 429 is to implement rate limiting, and the response to a 500 is to check server logs. For timeout issues, raise the timeout if needed, check server performance and optimize tool implementations.

*WebSocket resilience.* Confirm heartbeat/ping-pong, reconnection logic, message buffering during disconnection and connection timeouts. If connections drop, implement reconnection logic, check network stability, verify that the server supports WebSocket and review the firewall settings.

*WebSocket delivery.* When messages are not delivered properly, the reference advises acknowledging messages, handling those that arrive out of order and buffering while disconnected.